# Questions and Answers on the Data-Visualization Skill's Code

These answers cover Python patterns in the data-visualization skill of Anthropic's Data Analyst plugin.

**How does `format_number(val, format_type='number')` shorten chart labels?**
It tests the absolute value. At 1e9 or above it appends B, at 1e6 M, and at 1e3 K, each with one decimal. Smaller values print as whole numbers. The `'currency'` type uses the same thresholds with a `$` in front, `'percent'` returns `f'{val:.1f}%'`, and any other type returns `str(val)`.

**How does the helper reach the tick labels?**
It is wrapped in a `FuncFormatter` and set on the y-axis of a matplotlib axis `ax`:

```python
import matplotlib.ticker as mticker

ax.yaxis.set_major_formatter(mticker.FuncFormatter(lambda x, p: format_number(x, 'currency')))
```

**What does the small-multiples code (one panel per category) do with edge cases?**
With `n_cats` as the category count and `axes` returned by `plt.subplots`, one line handles a lone category:

```python
axes = axes.flatten() if n_cats > 1 else [axes]
```

Colors repeat through `PALETTE_CATEGORICAL[i % len(PALETTE_CATEGORICAL)]`, where `PALETTE_CATEGORICAL` is the skill's list of six hex colors and `i` is the panel index. Unused subplots are hidden with `set_visible(False)`, and `fig.suptitle` adds the overall title at `y=1.02`.

**Which library makes the interactive charts?**
Plotly Express does. The line chart is built with `px.line` using `x='date'`, `y='value'` and `color='category'`, adjusted with `fig.update_layout(hovermode='x unified')`, and saved with `fig.write_html('interactive_chart.html')`. The scatter plot on a DataFrame `df` looks like this:

```python
import plotly.express as px

fig = px.scatter(df, x='metric_a', y='metric_b', color='category',
                 size='size_metric', hover_data=['name', 'detail_field'],
                 title='Correlation Analysis')
fig.show()
```